**Imported project folders in Chat**

An imported project folder is the folder that a claude.ai import puts on a project in Claude Desktop on third-party (3P), the mode that works with an organization's own inference provider. In Chat, Claude can't read that folder until the user adds it to the project again. The step is needed once for each imported project, and importing the project another time doesn't make its folder readable.